**Five reconnection attempts, then background retries (Claude Agent SDK)**

Five is the number of unsuccessful reconnection attempts after which a remote MCP server, an external tool provider for a Claude Agent SDK agent, stops showing `"pending"`. Its status then becomes `"failed"`, or `"needs-auth"` in the case where authorization has to be done again. Recovery is still possible without any action from the application when the server uses HTTP or SSE and the error was transient: Claude Code continues retrying in the background, and the status can move from `"failed"` back to `"connected"`.